**Following slow tool calls and viewing tool UIs in the MCP Inspector**

A tool call that runs for a long time can be tracked in the MCP Inspector web client provided the server signals support, either through `capabilities.tasks` on a legacy-era connection or through the tasks extension on a modern-era one (legacy and modern being the Inspector's two protocol eras). That support makes the Tasks tab appear. Separately, a server exposing MCP App tools can have a tool's user interface drawn in a sandboxed frame, and the place where that happens is the Apps tab.